**Four questions a new teammate asks about Claude batches**

*We use several Claude models. Which of them can go through the Message Batches API?*

All of them. The Message Batches API, which processes large sets of Messages requests asynchronously at a 50 percent discount, is available on every Claude model. Claude Haiku 5.5 (`claude-haiku-5-5`), Claude Sonnet 5.6 (`claude-sonnet-5-6`) and Claude Opus 5.5 (`claude-opus-5-5`) are all supported, along with earlier versions such as `claude-opus-4-8`.

*One of our services runs on AWS and another on Google Cloud. Do they need to move?*

That depends on the offering they call. Batch processing of Messages API requests is available, with all models, on three platforms: the Claude API, Claude Platform on AWS, and Claude Models on Google Cloud (Anthropic managed). A service on any of these three can submit batches where it is.

*Can our Managed Agents workload get batch treatment too?*

No. Batch processing is not available for Managed Agents. A batch holds Messages API requests, so the batch discount applies only to work that is expressed as Messages requests.

*Every request in our nightly summarization job opens with the same long instructions. Is there a way to exploit that?*

Yes, with prompt caching. A prompt prefix is the opening part of a prompt, and when the requests in a batch share one, caching it can reduce both cost and latency. Expect uneven results: batch requests can be processed concurrently and in any order, so cache hits are provided on a best-effort basis. A cost estimate for the summarization job should not assume that each request finds the instructions already cached.